**So BlueFlame AI's product is basically a time-saver for analysts, right?**

Its COO says it goes further than that. Henry Lindemann of BlueFlame AI said of the Claude-powered platform, "This isn't just about saving time—we're enabling analysis that was economically unfeasible before." In Anthropic's case study he also described how BlueFlame surfaces insights that investment teams might have missed. Clients know what they want from their data, he said, but they don't always know all the questions to ask, so BlueFlame helps them "discover both questions and answers."